**Telling other slash commands that a feature is finished**

One Claude Code slash command can let others know a feature is ready by writing a flag file to disk. In the template from Anthropic's plugin-dev plugin, a marking command creates the file:

```markdown
---
description: Mark feature complete
allowed-tools: Write
---

# Mark Feature Complete

Writing completion marker...

Creating: .claude/feature-complete.flag
```

Another command, for example one that generates release notes, tests whether the file exists with `if [ -f .claude/feature-complete.flag ]; then ... fi`. The advanced-workflows reference of the command-development skill names this marker-file signalling Cross-Command Communication.